"Am I being honest about AI's role?" is one question a student can put to themselves about their use of AI. Two others are "Am I developing needed skills?" and "Is this helping me grow?" Asking such questions regularly supports ongoing growth and keeps AI use in line with one's values. The AI Fluency for Students course on Claude Academy offers them as examples of continuous reflection on AI practice, a habit it calls crucial.